"Old patterns" is the label for the section of an Agent Skill where time-sensitive information may stay. It is the single exception to a core quality check that authors run before sharing a Skill, a package of instructions that Claude reads from `SKILL.md`. The check asks for no time-sensitive information, unless that information sits in an "old patterns" section. Anywhere else in the Skill, content of that kind should be left out.